**`@modelcontextprotocol/sdk` 1.32.2 and file transfers**

`@modelcontextprotocol/sdk` is the package that the quickstart for building a Claude connector uses. Version 1.32.2 of it supports neither uploads nor downloads for Claude's file transfers, which use an experimental MCP extension. An upload is a user's file going from Claude to a tool on the MCP server, and a download is a file returned from the tool to Claude. File transfers need a library version that supports MCP revision 2026-07-28.